**A dedicated "summarizer" system prompt for compaction calls?**

*In my homemade setup, the summary step swapped in its own system prompt ("You are a summarizer…") and sent no tools. I'm switching to Claude's built-in on-demand compaction. Keep that habit?*

Leave that habit behind. With on-demand compaction, the Claude Platform beta enabled by the `compact-2026-09-04` header, the request carrying `"compaction": {"type": "summarize"}` should have the system prompt and the tools that the rest of the conversation has. If your regular turns send a prompt and five tool definitions, the compaction request sends that prompt and those five definitions. A conversation with neither sends neither.

A mismatch has a real cost on a model with preserved thinking: it invalidates the thinking in any turns that you keep.